# Incident review: a deploy script that killed the Managed Agents worker

This illustrative review concerns a Python worker serving a self-hosted Claude Managed Agents environment, the type in which tools execute in the team's own container.

**What happened.** A deploy script killed the worker process outright in the middle of a session. The worker got no chance to stop its in-flight work item or to upload the memory files that the agent had changed.

**Why the upload matters.** Anthropic stores the contents of attached memory stores, along with the agent's skills. The sandbox holds a copy made for the session, and memory changes have to sync back.

**Why the worker was still busy.** The service uses `EnvironmentWorker.run()`, which polls, dispatches and executes tools until it is cancelled. It differs from `.handle_item()`, which services one already-claimed item without polling.

**Fix.** The worker now runs as an asyncio task, and the deploy script sends `SIGTERM`, which cancels that task. On cancellation the worker stops the current item and uploads changed memory files before exiting.

```python
import asyncio
import contextlib
import os
import signal
from anthropic import AsyncAnthropic
from anthropic.lib.environments import EnvironmentWorker


async def main() -> None:
    environment_key = os.environ["ANTHROPIC_ENVIRONMENT_KEY"]
    environment_id = os.environ["ANTHROPIC_ENVIRONMENT_ID"]
    async with AsyncAnthropic(auth_token=environment_key) as client:
        worker = EnvironmentWorker(
            client,
            environment_id=environment_id,
            environment_key=environment_key,
            workdir="/workspace",
        )
        task = asyncio.create_task(worker.run())
        loop = asyncio.get_running_loop()
        for signum in (signal.SIGINT, signal.SIGTERM):
            loop.add_signal_handler(signum, task.cancel)
        with contextlib.suppress(asyncio.CancelledError):
            await task


asyncio.run(main())
```

**Follow-up.** `SIGINT` is wired to the same handler, so a manual interrupt takes the identical path. `contextlib.suppress(asyncio.CancelledError)` lets `main()` return normally once the cancelled task has finished.